**Code review: wiring structured outputs into a workshop agent (Python, Claude Agent SDK)**

The change under review makes the account-intelligence agent in Anthropic's agent-sdk-workshop use structured outputs, the Claude Agent SDK feature in which the model returns schema-validated JSON. `AccountBriefing` is a Python dataclass describing the briefing's fields. The author also proposes rewriting the agent's prompt to demand valid JSON.

```python
# In config.py
OUTPUT_SCHEMA = AccountBriefing

# In _build_options() of agent_base.py
output_schema = getattr(config, "OUTPUT_SCHEMA", None)
if output_schema:
    options_kwargs["output_schema"] = output_schema
```

**Comment 1, approved: placement.** The layout follows the workshop's pattern. The breakout's `config.py` declares the schema, and `_build_options()` in `agent_base.py` picks it up so that it can be passed to `ClaudeAgentOptions`, which is how the Python SDK receives it. Since `getattr` falls back to `None`, the `if` block is skipped for any config that leaves `OUTPUT_SCHEMA` undefined.

**Comment 2, blocking: the option name.** `"output_schema"` was copied from an example that the workshop presents as conceptual. The exact SDK parameter name may differ from one version to another. Please look up `ClaudeAgentOptions` in the Python SDK reference, search for "structured" or "schema", and confirm or replace this key before merging.

**Comment 3, not needed: the prompt rewrite.** The prompt can stay as it is, because the SDK handles schema adherence automatically. Prompt edits remain useful for tuning the content of the fields. If the list entries should be terse, a line such as "Keep each signal under 10 words" is the kind of addition to make.